`anthropic-slab-noncurrent-expiry` is one of the lifecycle rules for retained data in the Terraform setup of a customer-held Enterprise Frontier Safeguards (EFS) bucket on Amazon S3:

```hcl
rule {
  id     = "anthropic-slab-noncurrent-expiry"
  status = "Enabled"
  filter {
    prefix = "slab/"
  }
  noncurrent_version_expiration {
    noncurrent_days = 3
  }
}
```

Matching 3-day rules cover `media/`, `safeguards-data/slab/` and `safeguards-data/media/`. Inventory reports under `inventory/` and `safeguards-data/inventory/` expire after 14 days, and their noncurrent versions after 3. Two rules with empty filters apply to the whole bucket: one aborts incomplete multipart uploads 7 days after initiation, and the other clears expired object delete markers.